**Q: My Agent Skill eval outputs are piling up in random folders. What's the recommended layout?**

Create a workspace directory alongside the skill directory, for example `csv-analyzer-workspace/` next to `csv-analyzer/`. Each pass through the full eval loop gets its own `iteration-N/` directory in the workspace. Within an iteration, every test case has an eval directory, and that directory contains `with_skill/` and `without_skill/` subdirectories for the run that used the skill and the baseline run that didn't:

```
csv-analyzer/
csv-analyzer-workspace/
└── iteration-1/
    ├── eval-top-months-chart/
    │   ├── with_skill/
    │   └── without_skill/
    └── eval-clean-missing-emails/
        ├── with_skill/
        └── without_skill/
```

The test cases themselves stay in the skill directory, at `csv-analyzer/evals/evals.json`.